A `tool_result` that is dropped or trimmed to fix an async tool error in the Claude Messages API no longer delivers the removed output to Claude. This applies to fixes for 400 errors such as `was sent after the call ended` and `cannot be mixed with other content`. If Claude still needs the output, return it from a later tool call, for example, a call to a tool that reports the work's status.